**Listing a session's events from the shell**

To see the events of a Claude API session with the `ant` CLI, two naming rules combine. Events are nested under sessions, and nesting is written with a colon. Sessions are in beta, as are agents, deployments and environments, and the CLI groups beta resources under the `beta:` prefix. The resulting command is:

```bash
ant beta:sessions:events list --session-id session_01...
```